**The `cloudflared` service definition for MCP tunnels**

The `cloudflared` service forwards incoming tunnel requests to the proxy in the Docker Compose stack for MCP tunnels on Claude Platform (research preview). It takes `TUNNEL_TOKEN` from the environment. `network_mode: "service:mcp-proxy"` places it in the proxy's network namespace, so `localhost:8080` reaches the proxy. In the manual flow no ingress rules are pushed, which makes `--url` required; dropping it leaves cloudflared with no route, and every request gets a 503.

```yaml
command: tunnel --no-autoupdate run --url http://localhost:8080
environment:
  - TUNNEL_TOKEN
network_mode: "service:mcp-proxy"
```